**Turn-scoped system messages for recurring reminders**

A turn-scoped system message is a mid-conversation system message in the Claude Messages API that renders for one turn and costs nothing afterward. It suits reminders that repeat, such as a nudge that an agent harness sends after each batch of tool results ("request independent reads together"). Only the newest copy reaches the model, and nothing has to be deleted from the conversation history to achieve that.